**The Claude Approvals check on a fork's pull request**

The **Claude Approvals** check, which GitHub can require before a merge, has an extra condition on a pull request from a fork. It can pass only after a maintainer approves, and that maintainer, someone with write access, must not be the person who opened the pull request. Two conditions bring this into effect: Approvals is outside observe mode, in which the check ends neutral, and a rule in the policy file `.claude/approvals.yml` covers a file that the pull request changes.